# Worked example: tracing an HTTP log back to Anthropic TypeScript SDK calls

A service built on the Anthropic TypeScript SDK logged these requests, with IDs replaced by placeholders. The exercise is to name the method behind each line.

```
1 GET    /v1/organizations/academy/enrollments
2 POST   /v1/messages/count_tokens
3 POST   /v1/messages/batches/{message_batch_id}/cancel
4 POST   /v1/environments/{environment_id}/work/{work_id}/heartbeat
5 POST   /v1/sessions/{session_id}/archive
6 DELETE /v1/sessions/{session_id}
```

Line 1 is `client.organization.academy.enrollments.list({ ...params })`, which fetches an organization's Academy enrollments as an `AcademyEnrollmentsPageCursor`.

For line 2 the path alone is ambiguous. `client.messages.countTokens` and the beta `client.beta.messages.countTokens({ ...params })` share it; the beta one returns `BetaMessageTokensCount`. A POST to /v1/messages would be equally ambiguous, because `client.beta.messages.create({ ...params })` uses it and returns a `BetaMessage`.

The third request has the same two readings. On the beta side it is `client.beta.messages.batches.cancel(messageBatchID, { ...params })`, which yields a `BetaMessageBatch`. Beta `create` (POST /v1/messages/batches) and `retrieve` (GET /v1/messages/batches/{message_batch_id}) yield that type as well.

Two IDs appear in line 4, yet the beta method takes only the work ID positionally: `client.beta.environments.work.heartbeat(workID, { ...params })`. The response type is `BetaSelfHostedWorkHeartbeatResponse`.

Lines 5 and 6 both come from the beta sessions resource. The POST is `client.beta.sessions.archive(sessionID, { ...params })`, returning a `BetaManagedAgentsSession`. The DELETE is `client.beta.sessions.delete(sessionID, { ...params })`, returning `BetaManagedAgentsDeletedSession`.